"Exactly 40 words" is what a plant nursery's prompt demands for each printed care tag, and the tags that come back from the Claude API keep missing that number. The developer has added a loop that counts words and sends the request again, which makes the label printer wait longer.

The unit in the instruction is the problem. Large language models count tokens, not words, so asking for an exact word count or a word count limit is less effective than asking for a limit on sentences or paragraphs.

The prompt changes from

`Write care instructions for this plant in exactly 40 words: [plant details]`

to

`Write care instructions for this plant in 2 sentences: [plant details]`

For longer text, such as a web page about the same plant, a paragraph limit does the same job. Shorter output helps latency too, since fewer generated tokens mean a faster response.